# Code review: replacing a forced tool call for Claude Sonnet 5.6 (Python SDK)

The pull request moves a weather lookup from Claude Sonnet 5 to Claude Sonnet 5.6 on the Messages API. It changes only the model ID:

```python
client.messages.create(
    model="claude-sonnet-5-6",
    max_tokens=1024,
    tools=tools,
    tool_choice={"type": "tool", "name": "get_weather"},
    messages=[{"role": "user", "content": "What's the weather in Paris?"}],
)
```

**Blocking: forced tool use.** This call returns a 400 error, because Claude Sonnet 5.6 accepts neither the `tool` nor the `any` type of `tool_choice`. The replacement lets the model choose, names the tool in the prompt, and turns on strict tool use:

```python
client.messages.create(
    model="claude-sonnet-5-6",
    max_tokens=1024,
    tools=[{**tool, "strict": True} for tool in tools],
    tool_choice={"type": "auto"},
    messages=[
        {
            "role": "user",
            "content": "What's the weather in Paris? Use the get_weather tool.",
        }
    ],
)
```

**Blocking: the schema.** Each object in a strict tool's schema needs `additionalProperties: false`. Strict tool use handles only a subset of JSON Schema, so compare the `get_weather` schema against it.

**Blocking: the missing branch.** With `auto`, Claude Sonnet 5.6 may reply without calling the tool. The caller needs a path for that outcome.

**Before production: room for thinking.** Set an effort level, for example `output_config={"effort": "medium"}`, and leave space for thinking in `max_tokens`. Otherwise the response can end before the tool call.

**Before production: scope of `strict`.** The list comprehension marks every entry in `tools`. Apply `strict: true` only to tools that need it. If someone later adds the MCP, computer use or browser use toolset to this list, the comprehension must skip it, because those toolsets don't accept `strict`.